**Q: I'm new to equity research and have been reading Anthropic's initiating-coverage skill (anthropics/financial-services). How is Claude meant to write about a company's past results?**

Phase C of Task 5, the report assembly step, asks for a Historical Performance analysis of 1,200-1,800 words. Claude opens the Excel financial model, reads the `Income Statement` tab for historical data and the `Revenue Model` tab for revenue trends, and calculates key metrics such as revenue CAGR (compound annual growth rate) from 2020-2024.

Numbers come first and the explanation follows. The workflow gives this pattern for the opening: "Revenue grew from $XXM in 2020 to $XXM in 2024, representing a XX% CAGR. This growth was driven by..." The analysis therefore states starting revenue, ending revenue and the growth rate before it turns to the causes.